**Letting Claude Code work across several repositories**

A task sometimes touches code in more than one repository, for example a change in one project that requires a matching edit in another. For that situation, Claude Code can be granted access and permissions to extra folders. There are two ways to make the grant: pass the `--add-dir` flag on the command line, or use the `/add-dir` slash command.